**Terraform won't destroy my Anthropic environment. Why, and how do I get past it?**

The `anthropic_beta_environment` resource of the Anthropic Terraform provider has a boolean argument, `deletion_protection`, that defaults to `true`. While it is `true`, Terraform refuses to destroy or replace the environment, because either action deletes it.

Removal takes two steps. First set the argument to `false` and apply that change:

```terraform
resource "anthropic_beta_environment" "example_beta_environment" {
  name                = "python-data-analysis"
  deletion_protection = false
}
```

Once that change has been applied, you can destroy or replace the environment. The same order holds for a replacement as for a destroy: the `false` value has to be applied first.